`managed.policy_mode: layered` is a Claude apps gateway setting added in Claude Code 2.1.316. In this mode, every policy that matches a developer applies, not only the first one. The matching policies are combined by list order, each merged over the ones listed below it.

```
managed.policy_mode: layered
```